Deliveries flowing again doesn't mean your receiver has the full history. Anything Anthropic couldn't deliver while your key was unusable was dropped, and Anthropic doesn't tell you when it drops an event. Fill the gap yourself: confirm the endpoint's `state` is `enabled`, then check your resources, for instance by listing and validating encryption keys or listing storage buckets. This catch-up follows an outage of a customer-managed encryption key that organization webhook endpoints (Claude API, beta) depend on, during which the endpoints stay enabled.